**Q: What exactly gets removed from a solver's output before math-olympiad verifies it?**

Three kinds of material. The math-olympiad skill, a competition math solver in the anthropics/claude-plugins-official repository, tells Claude to strip the following before any verification:

- all thinking-block content
- all "Let me try..." / "Actually wait..." / "Hmm" prose
- all false starts and backtracking

From each solver agent's output, only the **Method**, **Proof** and **Answer** sections are extracted. What remains is the problem statement plus the clean final argument. The verifier, a separate agent that attacks the proof, receives that and never sees how the solver got there. The skill's stated reason is that the thinking trace biases a verifier toward agreement.